**I thought MCP was only about defining tools. Does the Claude Academy API course cover anything else on it?**

Tools are just one part of what the course teaches about MCP, the Model Context Protocol. The "Model Context Protocol" module in Claude Academy's "Building with the Claude API" introduces MCP, explains MCP clients and goes through project setup before reaching the lesson on defining tools with MCP. It then covers the server inspector and implementing a client. Resources take two lessons, one on defining them and one on accessing them. Prompts take two as well: defining prompts, and using prompts in the client. The module ends with a quiz on the Model Context Protocol.